Each time access is refused, a car wash chain's back-office service sleeps five seconds and repeats its call to Claude Platform's Compliance API. The refusals never clear, and the log fills up.

Waiting does not fix a key problem, and the status code says which problem it is. A 401 Unauthorized means that the key is not recognized, has been deactivated, or has expired. Re-enable or replace the key, then resend. A 403 Forbidden points at what the key may do: a required scope is missing, or the key is the wrong type. Create a key that carries the missing scope, or switch to the right key type, then resend.

The service should stop on either code and alert a person. When the 403 answers a project delete or a file delete, there is one more possibility to check: organization settings may have refused the delete.